Agents in Managed Agents gained a new element in Anthropic's TypeScript SDK for Amazon Bedrock on 2026-10-14. The addition is named `execution_identity`, and it shipped as an API feature in `@anthropic-ai/bedrock-sdk` version 0.35.0. A developer who needs it should confirm that the installed package is at that version or newer.